**Q: I've built several custom tools for Claude already. What's different about the Text Editor Tool?**

You write half as much. A custom tool has two sides, and both are your job: the JSON schema that tells Claude about the tool, and the function that does the work. A tool such as `get_current_datetime` or `set_reminder` needs that schema-and-function pair from you.

The Text Editor Tool removes the first side. Claude already has its schema and already knows how to request text editor operations. What remains for you is the implementation: functions that handle Claude's requests to view, edit or create files. Skip the schema authoring and go straight to handling the incoming tool use requests.